After deleting his only copy of a long system prompt, the builder of a beekeeping journal app hopes that Anthropic saved the text to disk, since Claude had been reusing it between requests.

Prompt caching on the Claude API is no archive. What it holds are KV (key-value) cache representations and cryptographic hashes of the cached content, kept in memory only and never stored at rest. After the minimum lifetime of 5 minutes (standard) or 1 hour (extended), entries are deleted promptly, though not immediately.

Both forms of the feature, automatic and explicit, are eligible for zero data retention (ZDR), with restrictions applying to Covered Models. Anthropic does not store the raw text of prompts or Claude's responses, except when a model's own data retention requirements apply, or where storage is needed to comply with law or combat misuse. He should keep prompts in his own repository.